# Worked Example: A Marketing Lead Checks Readiness for AI Agents

Priya leads a marketing team that plans to adopt multiplayer AI, meaning AI agents will take part in the team's work. She is working through the organizational checklist lesson in Claude Academy's course "Building Effective Human-Agent Teams," which offers five readiness questions covering open information, written owners, tools, checks on agent work, and a written goal.

She starts with the lesson's exercise and rates five statements about her team. Two areas stand out as weak.

The first is information. Campaign briefs sit in individual teammates' private documents, and most decisions are made in direct messages (DMs). The course warns that agents will struggle to stay up to date on a team that works this way, so what people and agents need has to be open and searchable. Priya applies one of the lesson's reflection questions: what is private by habit that could be open on purpose? The briefs qualify, since nobody ever decided to keep them private.

The second is ownership. Priya believes everyone knows their responsibilities, but nothing is written down. The other reflection question asks which of the five readiness questions the team would disagree about most, and she suspects it is this one. According to the course, work gets duplicated when roles are unclear, and the written record of who owns what should list agents as well as people.

Her ratings have built a prompt. She takes it to Claude, as the exercise intends, to turn these gaps into a plan.